An associate dean looking at the clinic budget asks whether an AI research helper means that students no longer need the legal database, or the hours they spend in it.

The research-start skill in the legal-clinic plugin of Anthropic's claude-for-legal repository lists its own limits, and they answer no:

- It does not provide authoritative citations. This is "Explicitly, by design," and the student verifies every cite before using it.
- It does not replace legal research. It accelerates the "where do I start" phase, and the research itself is still the student's.
- It does not replace Westlaw, which has the actual cases. The roadmap tells the student where to point the search.
- It does not guarantee that the roadmap is complete. The roadmap is a starting set of leads, and research may reveal sources that it missed.

The skill calls this a pedagogical safeguard: students still learn to research.